Strict tool use and structured outputs are the two features to pair with `tool_choice` type `auto` on Claude Opus 5.6, which rejects the forcing types `any` and `tool` with a 400 error. The prompt should also state when the tool applies. None of this guarantees a call: Claude Opus 5.6 might answer without using the tool, so the code reading the response needs a path for the case where no `tool_use` block is present.